`created_at`, the timestamp recording when a Message Batch was created, starts the clock on result availability in the Message Batches API. Results can be downloaded for 29 days from that moment. The `ended_at` timestamp, which marks the end of processing, plays no part in the count. Once the 29 days have passed, the results are no longer offered for download.